An attorney who needs to know what is still missing to prove a civil claim is served by a gap list, and one who needs to see which evidence supports which element is served by an element chart. Those two documents are the key outputs of a single workflow that lines up the evidence against each element of a cause of action or affirmative defense. Anthropic's claude-for-legal repository provides it as the civil element chart mode of the `/claim-chart` skill.